**Users keep asking to name their conversations instead of seeing the first prompt in the sidebar. Does the Claude Agent SDK support that, or do I need my own table of titles?**

The SDK handles it. In Python (`claude-agent-sdk` v0.1.51 or later), `rename_session()` appends a title entry to the session's transcript file. The next time you call `list_sessions()`, the name shows up as `custom_title`, and the session's `summary` shows that custom title too.

```python
from claude_agent_sdk import list_sessions, rename_session

rename_session(sid, "Haiku corner", directory=DEMO_DIR)

for s in list_sessions(directory=DEMO_DIR):
    print(s.custom_title or "(auto)", s.summary)
```

Here `sid` is the session ID and `DEMO_DIR` is the project directory. Sessions nobody has renamed have no `custom_title`, which is why the loop falls back to `"(auto)"`.